One attachment or the whole project? For a project in claude.ai's new projects experience (`is_coordinated: true`), the Compliance API for Claude Enterprise has a separate endpoint for each. A single attachment goes through Delete file, which needs the file's current ID, since each save assigns a new one, and a file worth keeping should be exported beforehand. Clearing the project along with its remote sessions, attachments and Claude's memory for it, which also halts a running session, is the job of Delete project. On success the deleted item disappears from API responses and its stored content is erased afterward, though leftovers are possible.